A systems administrator, Ingrid, looks after workstations with an aging terminal program. Users report that `>0q` appears on screen when they start Claude Code and that `>4m` is left behind after they exit. One of them asks whether something is typing by itself.

These characters are the ends of two control sequences from Claude Code. They get printed by terminals built on a VTE library older than version 0.53.

To stop the text, Ingrid updates Claude Code to v2.1.301 or later. Those versions skip both sequences when they identify such a terminal. If the text remains after the update, she can run `echo $VTE_VERSION` in the terminal's shell. On a VTE-based terminal, a result below `5300` means that the library is older than 0.53 and that the terminal needs updating or replacing.